**Q: Claude's Design plugin is only for getting feedback on mockups, right?**

No, feedback on mockups is one part of it. The Claude Marketplace listing for the Design plugin names six areas of design work:

1. critique
2. design system management
3. UX writing
4. accessibility audits
5. research synthesis
6. dev handoff

Mockup review falls under critique, the first of the six. The listing gives an example prompt for four of the areas (critique, UX writing, accessibility audits and research synthesis), while design system management and dev handoff appear in its description without a sample prompt of their own.